Anthropic's consumer data-deletion policy for data sent via Claude applies to consumer products such as Claude Free, Pro and Max. Its scope also reaches Claude Code when an account on one of those plans uses it. Under the policy, deleted conversations leave the history immediately and Anthropic's back-end within 30 days, with retention exceptions for policy enforcement and legal requirements. Claude for Work and the Anthropic API are commercial products and fall outside it.